A developer at a craft brewery is sketching how Claude could check fermentation tank readings. The readings come from a Model Context Protocol (MCP) server on the brewery's private network, and the router there drops every connection that starts from outside. Her sketch has a box labeled "forward a port," and she would rather not build it.

She can erase that box by using an MCP tunnel, which gives Claude a path to a private MCP server. The direction of the connections is what matters: a tunnel's connections start inside her network. Since they begin on the inside, the firewall needs no inbound rules for them.

Her assistant is an app that calls the Messages API, so it falls under Claude Platform, where MCP tunnels are in research preview and she must request access. The feature is also available in Claude Enterprise for members working in claude.ai.